A nurse coming off a night shift has a question about an HR matter at the hospital where he works. His employer runs Workday, and he would like to ask in Claude in ordinary words.

The skill that covers this is `workday`, part of the Sana from Workday plugin. The Claude marketplace listing describes it as a "Workday HR assistant for any question about the user's employer, workforce, or HR." The nurse's question falls within that scope.

The description also sets an order of steps for Claude. Before the first Workday call, Claude is told to read the live `workday-agent-routing` skill, so the routing instructions come ahead of any request to Workday. According to the listing, Sana uses only the Workday information that the nurse is allowed to see.